Seeing a short JSON configuration after loading https://academy.claude.com/mcp in a browser (with or without a trailing slash) rules out a server outage. What remains is the client: in a Claude chat, the tools menu should show Claude Academy as enabled, and in Claude Code the `/mcp` command is the check to run. A network that blocks academy.claude.com has to be opened up by the IT team. These steps diagnose an unresponsive Claude Academy connector or one reporting a connection error.